**Carahsoft as a channel for Claude**

Carahsoft is a channel through which Anthropic resells and distributes Claude to government entities. It is one of two purchasing options open to government buyers, the other being a direct purchase from Anthropic. Anthropic states that both options are available to government entities. Access to the Carahsoft route is restricted, however: commercial entities are not able to procure Claude through it.